Does the new test actually cover the case that was reported? That question should be answered, and the changed code should be read, before a bug fix written by Claude is merged. The advice applies to pull requests from Claude Tag, where Claude works from a bug report's thread in a channel, proposes the fix as a draft pull request and leaves merging to an engineer.